A warehouse systems administrator has written a markdown command for Claude Code and now hunts for the place where he is supposed to register it. In the minimal plugin example from the plugin-structure skill of plugin-dev, in the anthropics/claude-plugins-official repository, there is no such step. The example relies on auto-discovery, which it states as "Claude Code finds the command automatically." Its one command, `hello.md`, sits in the plugin's `commands/` directory, and the manifest `.claude-plugin/plugin.json` contains only `"name": "hello-world"` with no entry for the command. He also need not gather supporting pieces to match the sample, because the hello-world plugin has no dependencies: no scripts, no hooks and no external resources. Placing his markdown file in `commands/` follows the same pattern.